An agency developer building an event-ticket FAQ bot knows exactly which Claude Console workspace holds the project, and she's tired of telling new hires which entry to click when they first sign in to the `ant` CLI.

She can give them the workspace ID on the command line, which selects it directly and skips the workspace picker:

```bash
ant auth login --workspace-id wrkspc_01...
```

Without the flag, the first sign-in under a profile (the name a sign-in is stored under) asks for a workspace in the browser. Anyone who belongs to more than one Claude Console organization selects the organization first.

The choice matters because a regular `ant auth login` issues a token scoped to that one workspace. The CLI can only see resources that belong to it, so a new hire who picks the wrong workspace won't find the bot's resources.